**Question:** What can I configure on `web_fetch_20260209`? I was hoping to switch off cached pages.

**Answer:** That version has no field for it. In Claude's beta Messages API, the `web_fetch_20260209` tool definition takes `type` and `name: "web_fetch"`, plus ten optional fields: `allowed_callers`, `allowed_domains`, `blocked_domains`, `cache_control`, `citations`, `defer_loading`, `max_content_tokens`, `max_uses`, `strict` and `url_sources`.

```json
{
  "type": "web_fetch_20260209",
  "name": "web_fetch",
  "max_uses": 3,
  "max_content_tokens": 5000
}
```

Neither `use_cache` nor `response_inclusion` exists on `web_fetch_20260209`. Bypassing cached content needs `use_cache`, which `web_fetch_20260309` and `web_fetch_20260318` accept. For `response_inclusion`, the web fetch version to use is `web_fetch_20260318`.